Two teams at a comic-book publisher share one approval server for Claude: one owns the code that reviews prompts and tool calls, the other owns the code that reviews uploaded artwork notes. The prompt team's lead assumes a bug in the upload code could only affect uploads.

With Inference hooks, available only to Claude Enterprise organizations, that assumption is wrong. There is a single circuit breaker, a safeguard that trips when webhook failures attributable to the organization's AI security server are sustained. Failed prompt checks, failed tool call checks and failed file checks (file checks are in beta) all count toward it. Once it trips, checks of every kind stop, so broken upload handling can take prompt inspection down with it.

Administrators are told about a trip in the claude.ai notification center, which is where either team's admin would see the alert.